An hour can be enough for a medical practice to go from filling in Curative's form to signing a contract with the health insurer. After signature, license checks fall to a separate credentialing agent, and the provider's data and contract are loaded by agents so claims can be priced against the agreement. Before signature, the practice's redlines, meaning its marked-up contract changes, are compared with Curative's policy document, and both sides' edits are merged into a final document through Python written by Gwen, Curative's provider-contracting agent.